Claude Models on Google Cloud is the name of two separate platforms, told apart by a suffix. The one marked (Anthropic managed) is operated by Anthropic. The one marked (Google managed) is partner-operated. Microsoft Azure customers reach Claude through Microsoft Foundry, which belongs to the Anthropic-operated group. Because feature availability varies by platform, the suffix matters when checking what a Google Cloud deployment of Claude supports.